# Help desk Q&A: Claude for Government accounts refused on the agency network

These answers apply when the agency's proxy enforces a tenant restriction, meaning that it sends Claude for Government an allowlist of tenants in the `Anthropic-Allowed-Tenant-Ids` header.

**"I tried to sign in and saw 'This account isn't permitted from this network'. What happened?"**
The account belongs to a tenant that is not on the network's allowlist. That refusal page appears at sign-in and offers two routes: sign in with an authorized account, or contact the IT administrator.

**"I was already signed in, and an error appeared while I was working."**
If it reads "Your organization restricts which accounts can be used from this network. Contact your IT administrator.", the cause is the same. Users see this wording when the restriction starts during an existing session, or when their application makes a background request as an unlisted tenant.

**"Can I use my personal Claude account for Claude for Government instead?"**
No. Personal accounts live on `claude.ai`, which is a separate host, and they cannot sign in to Claude for Government.

**"My Claude for Government account doesn't work on `claude.ai`. Is the restriction blocking it?"**
No. A Claude for Government account cannot sign in to `claude.ai` in any case.

**"Does the allowlist header decide whether I can reach `claude.ai` from this network?"**
It does not. The header governs Claude for Government traffic only, so access to `claude.ai` lies outside it.